**The scope of an `allow` result in `user.tool_confirmation`**

`"result": "allow"` in a `user.tool_confirmation` approves the input of one tool call in a Claude Managed Agents session. With async tools, two limits apply. The allowed call can start even though an earlier call is still waiting, so arrival order does not fix execution order. And the confirmation says nothing about files, the shell's working directory or its variables, which other calls can alter while this one waits. The Python SDK sends it this way, where `call` is the tool use event:

```python
client.beta.sessions.events.send(session.id, events=[
    {"type": "user.tool_confirmation", "tool_use_id": call.id, "result": "allow"}
])
```